**Q: What would I actually use Claude with OnePay for? Some examples would help.**

OnePay's listing in the Claude marketplace gives three examples: reviewing last month's budget, analyzing a category of spending, and saving up for your next milestone. The first looks back over a finished month, the second narrows in on one type of expense, and the third looks ahead to a goal. The listing says that in each of these cases OnePay gives Claude real-time access to your data so you can review your financial life in one place.